The git server at a game studio went down on Friday evening. On Monday, help desk technician Ravi gets a screenshot of a warning on the **Plugins** page, though the artist who sent it says sessions still start.

Claude Desktop on 3P behaves this way when the server of an unpinned plugin marketplace (a plugin catalog not fixed to one version) is slow or an update fails. A session waits up to 5 seconds for the marketplace's answer and up to 30 seconds in all, then starts with the copy it has. After a check that fails or gets no answer, or a new version that doesn't install, new sessions don't ask that marketplace again for five minutes.

In Claude Desktop 19.28495.1 or later, once checks have failed for a day, the **Plugins** page shows "Couldn’t update this marketplace for over a day" under the marketplace, with the reason.